**Q: If my Claude Code hook approves a tool call but the tool's own permission check then errors out, does the hook's approval win?**

No. Claude Code 2.1.323 (November 12, 2026) changed two cases involving hooks and failing permission checks:

- **After a `PreToolUse` hook returned "allow":** if the tool's permission check fails with an error, Claude Code decides the call as if no hook had answered.
- **After a `PermissionRequest` hook rewrote the input:** if the tool's permission check fails on that rewritten input, Claude Code asks again. Where nobody can answer, it refuses the call.

In neither case does the hook's response carry the call past the failed check.